Halfway through a long data-migration session, an engineer notices that the agent's CRM key can be inserted into request bodies as well as headers. The CRM reads it only from a header. The engineer wants to tighten this without restarting the migration or breaking authentication.

The key is an `environment_variable` credential in a Claude Managed Agents vault, meaning a placeholder in the sandbox is swapped for the secret as requests leave. Its `injection_location` setting, with booleans `header` and `body`, can be updated in place. The update needs only the field being changed:

```json
{"injection_location": {"body": false}}
```

On update the fields merge individually, so this disables body substitution and leaves `header` unchanged. Creation works differently: there, a field omitted from the object defaults to `false`. The running session picks up the update on its next operation, so the migration can continue without a new session.